**Two Agent Battle machines sharing one relay key**

Running Agent Battle's setup on two machines from the same copied repo or key can leave a bot's connection to the event server down. The machine being repaired needs a key of its own, which `rm .relay-key && ./setup.sh --restart` mints. The `cwc-fix` troubleshooting command in anthropics/cwc-workshops recognizes this situation by a relay line in `/tmp/mc-bot.log` that reads `superseded by another registration`.